**`content_scan` can differ between reads**

The `content_scan` object of a plugin version, which holds the result of that version's content scan, may show one result on one read through the Plugins API and another on a later read. The later result is the one to act on. For example, if a scan read `processing` earlier and now reads `completed` with `fail`, stop waiting and follow the steps for a failed scan: read `reason`, then change the files and store a new version, or accept the concern in claude.ai.